**The `/` menu in Claude Code differs between users**

The `/` menu in Claude Code does not show an identical set of built-in commands to everyone. Some built-in commands depend on your platform or your plan, so they are not visible to every user. Separately, a few commands that are available are deliberately left out of the menu. Those hidden commands still run when you type their full name.